A storage-tracking script at a podcast network subtracts a file from its totals only when it sees a "file removed" event. The totals keep overstating what exists, and several counted files return 404 when fetched.

The script watches `claude_file_deleted` in the Claude Compliance API's Activity Feed (`GET /v1/compliance/activities`), and that event does not cover every removal. A file deleted together with its chat has no `claude_file_deleted` activity. The trace to look for is the chat's `claude_chat_deleted` activity, so the script should pass both values to the `activity_types[]` filter and map each file to its chat.

One gap remains. When the organization's retention policy deletes a chat, the feed records no `claude_chat_deleted` activity either. The absence of both events is therefore no proof that a file still exists.